**Opting into Resumable Messages: do I lose fallback on declined turns?**

*We're weighing the beta, and a coworker says a refused turn just dies once resumption is on. True?*

Your coworker is mistaken. Resumable Messages (beta, header `resumption-2026-10-08`) on Claude Platform works together with refusals and fallback: when one model refuses a turn, another model can take that turn over.

Don't mix it up with the flow for ordinary requests. A fallback credit token comes from a request without Resumable Messages. A request that carries one and has no resumption token gets a 400 error with the code `resumption_token_required`, so send that retry without `resumption` too.

If you continue after a refusal with a new `user` message, send error results for the `tool_use` blocks, and don't run those calls.